A looping bug in a beekeeping journal app fires Claude API requests all weekend. Its developer, who has only the $100 USD monthly API credit from Claude Max and has never bought more, dreads finding the overrun on his subscription bill.

That charge won't appear. API usage is never charged to the Claude plan. When an organization linked to a Max, Ultra, or Team plan has no credits left, its API requests stop until the next monthly API credits arrive. The exception is an organization invoiced through Anthropic sales, where extra usage is billed as usual.

After fixing the loop, he can wait for the next billing cycle. To resume sooner, he opens the Billing page in the Claude Console (`platform.claude.com/spending/billing`) and either purchases credits or turns on auto-reload.